Tax filing is concentrated in a small span of days, so a system that explains returns to filers has to handle a peak in demand. Anthropic's case study of Intuit says that this requirement was met for millions of TurboTax customers in peak season, with safety, security and reliability that Intuit could depend on. The model that scaled to that demand was Claude.